Model choice on the Claude API belongs at the level of the conversation. Separate kinds of traffic can run different Claude models, but a single conversation should stay on one. A router that swaps models partway through starts the prompt cache over and, for many pairs of models, drops the thinking that the earlier model produced. Where the work varies inside a conversation, changing effort, the setting for how many tokens the model spends, is the better option.